While reviewing outgoing traffic from a customer-support bot, Yuki, a site reliability engineer, finds an unfamiliar label on some requests to Claude: `fallback-refusal-middleware`. Nobody on her team wrote that string, and it appeared after a dependency update.

The label comes from the Anthropic Python SDK. Starting with version 0.111.0, released on 2026-06-18, the SDK tagged requests from its refusal-fallback middleware with `fallback-refusal-middleware`. That middleware is the client-side way to fall back after a refusal, meant for API providers that do not support server-side fallbacks. The tag tells Yuki that the bot uses it.

Fallback support changed again in version 0.120.0 (2026-07-24). That release expanded the client-side fallback credit token types and added a default option for server-side fallbacks. If her team wants either of those additions, 0.120.0 is the minimum version.